**My Zoom chatbot will run on a backend with no user logged in, so Server-to-Server OAuth is the right app type, correct?**

No. The Team Chat setup guide in the Zoom plugin from Anthropic's `knowledge-work-plugins` repository marks this as a critical warning: do not select "Server-to-Server OAuth". According to the guide, Server-to-Server OAuth apps do not support the Team Chat/Chatbot features, and only the General App (OAuth) type supports chatbots and Team Chat integrations. To create the app, go to the Zoom App Marketplace at marketplace.zoom.us, click Develop → Build App, and choose General App (OAuth) as the type.